`[REQUIRED]` and `[TUNE]` are the two tags placed on applied changes in a `/claude-api hillclimb` report for a Claude-powered app. `[REQUIRED]` marks a fix for something broken, such as a parameter that errors on the target model. `[TUNE]` marks a judgment call that improved the eval score but that the user could reasonably decline. Each change currently in the codebase is listed with one tag and its one-sentence "why" from `change.md`, the per-round change note, so the user can accept the diff selectively.